The managing partner of a small engineering consultancy competes against much larger firms and wonders whether other leaders have found that AI narrows the gap or saves real time.

Anthropic published two relevant accounts from the first leg of its Claude SMB Tour, alongside a new release of Claude for Small Business. Pedro Rubio, Founder and CEO of Blackfyre GovCon in Washington, D.C., said: "What used to take me 120 hours now takes me five minutes." Cara Roellgen, Director of Strategy and Innovation at KBSO Consulting in Carmel, Indiana, whose firm has 40 people, said: "I really see Claude as an equalizer for small businesses, where we can do stuff as big as a 100 person, 200 person firm now." Both statements are the speakers' own reports about their companies.